**Changing one detail of a user profile without resending the rest**

A platform that wants to rename a user profile, or adjust one of its other details, does not have to send the whole record again. Fields left out of the request stay as they were. A user profile records an entity the platform serves, such as an end-user. The Claude API operation with this behavior is Update User Profile, found among the beta endpoints, and it uses the POST method on `/v1/user_profiles/{user_profile_id}`.